**Overriding Claude Code's git context for a single session**

*Can I change the git instructions behavior for one run without editing settings.json?*

Use `CLAUDE_CODE_DISABLE_GIT_INSTRUCTIONS`. It is the per-session override for Claude Code's `includeGitInstructions` setting, and it takes precedence over that key for one session.

`includeGitInstructions` is the Boolean, `true` by default, that decides whether Claude Code gives Claude its built-in commit and pull request instructions plus the git status snapshot (branch, main branch, `user.name`, `git status` output, recent commits). That key lives in a settings file and suits a lasting choice, such as a project that relies on its own git workflow skills. `CLAUDE_CODE_DISABLE_GIT_INSTRUCTIONS` suits a one-off. When the two disagree, the override wins for that session.